At `session.identity`, Claude Code's sec-default mod refuses a caller in the `user` tier, where a person's plugins sit, and the call resolves with `deny`. Every other caller continues past that tier, so a person's plugin neither calls, sees nor answers the event. Where sec-default is not seated, a person's hook by design sits above `privacy` and can see or answer a call that no organization's mod made. What it sees includes `accountId` and `accountCreatedAt` and, under a pin, the organization's fields and the pinned `email`.